**Unique session names and new `/config` rows in Claude Code 2.1.232**

Claude Code 2.1.232 made interactive sessions on one machine keep unique names. If a user starts a session, or renames one, using a name that another live session already holds, the session gets a `name-word-word` variant and the user is told. The release also added two rows to `/config`: "Dialog expiry" and "Messages from your other sessions". The second row sets whether inbound cross-session messages are accepted, held or refused.